When a failing Vanta compliance test calls for an infrastructure fix, Claude can write targeted remediation as infrastructure-as-code (IaC), working against the code the user has locally. A pull request is opened once the user is ready for it. This work belongs to Fix Test, one of the two skills that the Vanta plugin for Claude includes to start.